**A conversation between two engineers planning a high-volume Claude API agent**

**Priya:** We launch with six tools. Which context features belong in version one?

**Marco:** Prompt caching on the tool definitions, from day one. It lowers what we pay for those repeated tokens on later requests.

**Priya:** Isn't there a surcharge?

**Marco:** Cache writes cost 25 percent more than base input pricing. We get that back on the second request that hits the cache.

**Priya:** What about tool search, where definitions load on demand?

**Marco:** Later. It shrinks the set of definitions loaded upfront, and it fits agents with 10 or more tools, most of which aren't needed each turn. We add it when we reach 10 tools, or earlier if baseline context usage becomes noticeable.

**Priya:** And after that?

**Marco:** Context editing, once individual conversations get long enough that the early results no longer matter. It strips old `tool_result` blocks, the outputs of earlier tool calls, out of the history after they've been used. The conversation carries on without a restart.

**Priya:** That leaves programmatic tool calling.

**Marco:** That's the last item, and it's conditional. It has Claude write one script for a sequence of calls. We consider it if we see repetitive chains of small tool calls that could run as a single batch.

**Priya:** Do we switch caching off when tool search arrives?

**Marco:** No need. All four can be used together, because each solves a different piece. A long-running agent can use tool search so fewer definitions load, caching to amortize the cost of those that remain, and context editing to trim stale results.